The `youtube-transcriber` skill, included in the YouTube Transcriber plugin on the Claude marketplace, names trigger phrases in its description, which are the wordings it is meant to respond to. One of them is "transcribe this video". The skill transcribes YouTube videos and playlists by extracting their auto-generated captions directly from the browser.